**Q: Could someone paste the full shell sequence for building the Claude storage bucket on Google Cloud? I keep losing track of the order.**

For customer-owned storage in Enterprise Frontier Safeguards (beta), run these in the folder that holds `customer-bucket-setup-gcs.tf`, the Terraform file from the Claude Console:

```bash
gcloud auth login
gcloud auth application-default login
gcloud services enable storage.googleapis.com --project acme-claude-storage
gcloud services enable cloudkms.googleapis.com --project acme-claude-storage
gcloud services enable iam.googleapis.com --project acme-claude-storage

terraform init
terraform apply \
  -var "project_id=acme-claude-storage" \
  -var "project_number=123456789012" \
  -var "organization_id=8a3f2c1e-5b7d-4e9a-a1c6-2f4e8d0b7c35" \
  -var "bucket_name=acme-claude-retention" \
  -var "region=us-east5"
```

You sign in twice, enable three services, then initialize and apply. Replace the sample values with yours in the `--project` flags and all five `-var` options. The Console dialog shows both `terraform` commands with your own values.